**My teammate told me the Zoom REST API is really big, hundreds of endpoints, and not only for meetings. Is she exaggerating?**

She is not. According to `build-zoom-rest-api-app`, the Zoom REST API reference skill in the partner-built Zoom plugin of Anthropic's knowledge-work-plugins repository, the API provides 600+ endpoints. The skill describes them as a way to manage meetings, users, webinars, recordings, reports and all Zoom platform resources programmatically. Meetings are therefore one resource among several, and the skill presents itself as guidance for building server-side integrations on top of this API.